**Q: I figure a Claude skill is never really finished and I should keep revising it after launch. Am I right, and what should I watch for?**

You are. Anthropic's Complete Guide to Building Skills for Claude calls skills living documents and says to plan on iterating from three kinds of feedback. Undertriggering signals are the skill not loading when it should, users enabling it manually, and support questions about when to use it. Overtriggering signals are the skill loading for irrelevant queries, users disabling it, and confusion about its purpose. Execution issues are inconsistent results, API call failures, and users needing to make corrections.